Running several instances of the same worker in a Claude Managed Agents multiagent session (beta) takes just one roster entry, because the coordinator (the delegating agent) can spawn many copies of any agent on its list. What is limited is the number of different agents: 20 at most. With the `multiagent_20261001` type, those agents are the entries of `subagents.predefined_agents` in the coordinator's `multiagent` field.